Daniel keeps his savings partly in crypto and is cautious about connecting any software to his exchange account. Before adding anything to Claude, he wants to know whether it could move his money or only look at it.

For the OKX-Global-ATK-Simple plugin in the Claude marketplace, the listing answers this in its first sentence: "The OKX connector enables read-only access to one of the largest crypto exchanges." The connector is the part of the plugin that links Claude to OKX, and its access is read-only. The listed tool names fit that description, since they are lookups such as account_get_balance and account_get_positions.

The description of OKX as one of the largest crypto exchanges is the listing's own claim. Daniel can add the plugin through the "Add to Claude" link on its marketplace page.